**Scripting teams and spending caps for a claude.ai organization**

Whenever a film-production company starts a new show, its systems engineer has to invite crew, place them in a team and cap spending. The company has a Claude Enterprise (claude.ai) organization, and the engineer wants one Python script for the job.

Claude Enterprise organizations get members, invites, and usage and cost analytics (beta), plus Enterprise-only endpoints: groups and group members (read and write), custom roles (read only), spend limits and the Claude Enterprise Analytics API. The script can therefore build groups, though it can only look up custom roles.

Every call uses a scoped key that the primary owner creates in claude.ai with the matching scopes, not an `sk-ant-admin` key; custom-role reads use `read:members`. Current SDK releases expose the endpoints under `client.beta.organization`, through accessors such as `.rbac_groups`, `.rbac_roles`, `.spend_limits` and `.analytics`.